Folder handling accounts for nine of the 15 tools in one meeting integration for Claude. The names that refer to folders are `create_folder`, `update_folder`, `delete_folder`, `share_folder`, `get_folder` and `list_folders`. Those that refer to folder items are `list_folder_items`, `add_folder_items` and `remove_folder_items`. All nine appear in the Claude marketplace listing for Read AI, an AI meeting notetaker and meeting intelligence platform.